**Q: `started_by_user` is empty on a cloud Cowork session that a person clearly started themselves. Is that a bug?**

That is expected. A remote session in the Compliance API (Claude Enterprise only) has exactly one kind of owner: a user or an agent, never both. When a user owns it, the owner appears in the `user` object, and both `agent_id` and `started_by_user` are `null`. So read `user`, not `started_by_user`, to identify the person.

The `user` object holds the owner's `id` and `email_address`. Allow for a missing email: `email_address` is `null` when the user is no longer a member of an organization that your Compliance Access Key can read, so `id` is the value to rely on.